**Copy error details and `Raw error`**

Copy error details is a control, also shown as a copy icon, that sits next to an error in the Claude for M365 Office add-ins. When the add-ins connect through an LLM gateway or a cloud provider such as Amazon Bedrock, Vertex AI, or Microsoft Foundry, selecting it gives access to the error details, where the text under `Raw error` is the gateway's or provider's own message. It is useful on errors such as 400 and 401.